A cost estimate that assumes cached tokens always cost one tenth of base input will overstate the bill on eight Claude models. Reads cost one twentieth (0.05x) on Claude Sonnet 5.5, Sonnet 5.6, Opus 5.5 and Opus 5.6, and one fortieth (0.025x) on Claude Mythos 5.1, Fable 5.1, Mythos 5.2 and Fable 5.2. The 0.1x figure is only the standard rate for the remaining models. These ratios price cache hits and refreshes in prompt caching on the Claude API.